A campground-reservation assistant should be free to look around a park's site but stop at certain actions. Its developer began pasting the same permission check into each method of the driver, the class that operates the browser.

The browser toolset in Anthropic's Python and TypeScript SDKs (beta, supported on models including `claude-opus-5-5`) has one place for that check: the `confirm` constructor option. Once given a callable, the SDK calls it before every call that is about to run, so code or a person can allow or block the action. With no callable, nothing is asked.

```python
from anthropic.tools.browser import BetaConfirmContext

def confirm(context: BetaConfirmContext) -> bool:
    return context.member != "type"

browser = MyBrowser(backend, confirm=confirm)
```

Here `MyBrowser` is the developer's driver, and every `type` call is refused. Enabling `javascript_exec` or `file_upload`, both off by default, makes `confirm` mandatory.